**Reference card: three numbers in risk detection, and what each one means**

Risk detection in self-hosted Claude Managed Agents runs checks that review agent sessions, with one model doing the reviews: Claude Haiku 5.5. Three figures come up whenever its cost is discussed, and each answers a different question.

**The cost of a check**
- *Where it is:* the **Risk detection** page, which administrators see.
- *What it covers:* the last check that completed.
- *Reading it correctly:* a check that is still under way is not the last completed one, so the figure refers to the check that finished before it.

**The model's rates**
- *Where they are:* Model pricing, which the risk detection pricing page links to.
- *What they cover:* Claude Haiku 5.5 on the Claude API.
- *Reading them correctly:* the review calls go through your server's inference provider, the service that carries its model calls, and that provider is the one that bills you for them.

**The daily spend limit**
- *What it is:* $2,000 USD per day.
- *What it does:* checks stop when spend reaches it.
- *Reading it correctly:* the amount is reckoned at list prices, which are the yardstick for progress toward the limit.

A short example shows how to pick among them. Someone who asks "what did our latest finished check cost?" needs an administrator to open the **Risk detection** page. Someone who asks "what does Claude Haiku 5.5 cost on the Claude API?" needs Model pricing. Someone who asks "at what point do checks halt?" needs the limit, quoted in full as $2,000 USD a day at list prices.